**One yes and one no for ZDR and HIPAA?**

*I remember MCP tunnels on Claude Platform being excluded from zero data retention, but I thought HIPAA went the other way. Am I misremembering?*

You are, on the second half: the answer is no for both. MCP tunnels on Claude Platform are not HIPAA eligible, and they are not eligible for zero data retention (ZDR) either.

| Item | Zero data retention | HIPAA |
| --- | --- | --- |
| Status | Not eligible | Not eligible |

An MCP tunnel connects a Claude Platform workspace to private Model Context Protocol (MCP) servers so that Claude Managed Agents or the Messages API can call them. The feature is in research preview on every model, and the applicable endpoint for both statuses is `/v1/tunnels`.